**Q: So if our official documentation clearly covers a plain factual question, the customer-research skill lets Claude just answer without escalating, right?**

Right. Clear coverage in official documentation is the first situation that the customer-research skill, in Anthropic's customer-support plugin, lists for answering directly. The list also includes cases where multiple reliable sources corroborate the answer, where the question is factual and non-sensitive, where the answer involves no commitments, timelines or pricing, and where similar questions have been answered before with confirmed accuracy. Topic still matters, though: the same skill says to escalate or verify questions about matters such as pricing, legal terms, security or roadmap commitments.